**Q: There's a file in my repo's `.git` folder with "claude-sandbox-quarantine" in its name. What is it, and can I get the original back?**

It's a symlink that Claude Desktop renamed. Version v6.6395.0 (2026-11-17) changed sandboxed shell commands in Code: after each one, a symlink that appeared in a repository's `.git` folder during the session is renamed to this pattern:

```
.<name>.claude-sandbox-quarantine-<id>
```

If the disk is full or the name is too long, the symlink is deleted instead of renamed. To keep one that was renamed, wait until no session uses the repository, then rename it back to its original name.